A jewelry seller with eight posts to design asks why the images arrive date by date, and what happens if Canva starts refusing requests.

The pacing is quota protection in the canva-creator skill of Anthropic's small-business plugin. Claude generates one calendar row at a time. A row's candidate designs fire in parallel, but rows run sequentially with a 30-second gap. The first `RATE_LIMIT_EXCEEDED` error in a session gets a 60-second wait and one retry. On the second, or on any `quota_exceeded` or daily-cap error, Claude stops and asks her how to proceed instead of looping on retries. The choices are one candidate per remaining row, resuming in 60 minutes, or moving on to captions. When a single candidate fails, only that candidate is retried, never the whole row.